Check O6, artifact alignment, is one of the cross-checks in the `k12-lesson-differentiation` skill of Anthropic's k12-teacher-skills repository. Claude is told to run all checks and to make no document until every item passes. In its plan-to-tier direction, O6 lists each task the teacher plan says students do: tier problems, the exit ticket, the anchor activity and early-finisher work. Each needs a printed student-facing block on at least one tier document, the worksheets for the below, at and above tiers. The anchor activity goes on all three through this block:

`from_shared: anchor_activity`